`RETURNING id` makes the pause statement in a self-hosted Claude Managed Agents restore print the IDs of the scheduled deployments that it paused, and you should save that output:

```sql
UPDATE deployments SET paused = TRUE, next_run_at = NULL
  WHERE archived_at IS NULL AND NOT paused RETURNING id;
```

Run the statement before a server starts, when the backup was taken on 0.20.0 or later. Without it, scheduled deployments run on the schedules held in the backup, including deployments that someone archived, paused, or edited afterward.